Claude Opus 5.6 and Claude Sonnet 5.6 differ in base price and comparative latency. Opus 5.6 charges $4 per million input tokens and $20 per million output tokens and is rated Moderate. Sonnet 5.6 charges exactly half, $2 and $10, and is rated Fast. Several other specifications match: a 1M-token context window, 128K max output, adaptive thinking that is always on (the model decides how much to think), `medium` as the default effort on the Claude API, and a reliable knowledge cutoff of October 2026.